**Decision boundaries in a Claude Tag task**

A Claude Tag task (Claude in Slack) should say which decisions Claude can make alone and which it must bring back before acting:

```text
@Claude update the retry logic the way this thread decided. Handle test failures and lint yourself. Come back to me before changing any public interface, and for anything you're not sure is in scope.
```

Without this, Claude judges each case itself. It may make a change the requester wanted to see first, or ask so often that most of the task is spent waiting. Such instructions steer Claude without restricting it, so a decision that must come back also needs an enforced control.